A new research team at a publishing house has just been given its own workspace, and Tomás, who administers the company's Claude API organization, needs that workspace included in the monitoring the company already has. The organization has a telemetry destination, meaning an OpenTelemetry destination registered through the Claude API, and that destination keeps a list of workspaces.

Tomás uses Add a Telemetry Destination Workspace, one of the Claude API's Organization endpoints. It is a POST request whose path carries two IDs, the destination's first and the workspace's second:

```
POST /v1/organizations/telemetry_destinations/{destination_id}/workspaces/{workspace_id}
```

Each call adds one workspace to the destination's workspace list. If two teams had arrived that week, Tomás would send the request twice, once with each `workspace_id`.